**Marketing, Customer support, Product management, and Biology research plugins**

Marketing, Customer support, Product management, and Biology research are part of the set of 11 plugins Anthropic open-sourced for Cowork, where plugins bundle skills, connectors, slash commands, and sub-agents. Marketing drafts content, plans campaigns, and manages launches. Customer support triages issues, drafts responses, and surfaces solutions. Product management writes specs, prioritizes roadmaps, and tracks progress. Biology research searches literature, analyzes results, and plans experiments.